**Kind-specific information on review items in Anthropic's Compliance API**

Some information about a review item is specific to the kind of item it is, and Anthropic's beta Compliance review API gives that information a dedicated type. Only one variant appears for it in the API reference:

```
BetaComplianceReviewMessageDetails
```

The enclosing type, described by Anthropic as "What is particular to one kind of review item," is named `BetaComplianceReviewItemDetails`.